Kwame manages a product engineering group and has one condition before anyone adopts an AI coding tool: the work has to be checked, and bad changes must not get pushed.

The last step of Anthropic's "Claude Code, Level 1: From Ticket to Pull Request" workshop is "put checks in place," and it has three parts. Attendees run the review command in Claude Code:

```
/code-review
```

They then build a subagent that reviews the change against their own standards. Finally, they add a hook that blocks a bad push. The step puts into practice one of the workshop's habits, letting subagents and hooks check the work. Kwame's engineers would leave with both the review subagent and the hook, having built them on a real ticket for a fintech merchant console.